High-volume repetitive work, a need for fast iteration cycles, and clear performance metrics that make return on investment measurable are the traits said to make a function a good place to prove AI agents. Software development, customer service, marketing and sales, and supply chain, logistics and operations share them. Their expected-impact scores sat within a range of 44% to 57%, which the 2026 State of AI Agents Report reads as several viable entry points instead of a single dominant use case.